An IT contractor who looks after the systems of several travel agencies is asked to write down which address a new Claude add-on talks to. One of his clients plans to work on its travel CRM by chatting with Claude, and he needs the host name for his notes.

The add-on is the itinovo CRM plugin from the Claude marketplace, which works on itinovo, a CRM for travel agencies, tour operators and DMCs. Under "What's included", its listing shows a connector named Itinovo Crm, the component that links to the outside service. The listing says that it connects to this host:

```
api-crm.itinovo.com
```

He records the connector name as Itinovo Crm and the address as api-crm.itinovo.com. The listing shows the connector alongside the plugin's skills, such as import-clients and log-client-emails.